Nothing crashes in a language-exchange chat app after its SDK upgrade, yet a logging wrapper no longer recognizes streamed replies. The wrapper tests each object with `isinstance(x, anthropic.Stream)`, and the objects come from `client.messages.stream()`.

In version 1.x of the `anthropic` Python SDK, that test returns `False` for such objects, and the same holds for `AsyncStream`. A compatibility shim used to make the check match; the shim and its `DeprecationWarning` are both gone. The classes to check for live in `anthropic.lib.streaming`:

```python
from anthropic.lib.streaming import MessageStream

isinstance(x, MessageStream)  # objects from client.messages.stream()
```

Async code checks for `AsyncMessageStream` from the same module. A blanket replacement would be wrong, though: `Stream` stays correct where the value really is a raw stream returned by `create(stream=True)`. The developer should trace where each tested object originates and keep `Stream` only in those places.